A partner has asked Oren, a litigation associate, for in-depth research on an unfamiliar question, with a citation behind each point. He wonders whether he can start that research in Westlaw from the legal plugins he already uses.

Anthropic's Claude for Legal repository lists a plugin called cocounsel-legal (Thomson Reuters). It has one command:

```
/cocounsel-legal:deep-research
```

The command uses the deep-research skill to run Westlaw Deep Research. It works in three steps: it starts the research, polls it, and presents a fully cited report. That cited report is what Oren needs for the partner's request.

Every output from the repository's plugins is a draft for attorney review, not legal advice or a legal conclusion. Oren still reviews and verifies the report before relying on it.